An Owner or Admin of a Claude Enterprise organization who opens Organization settings > API looking for a way to pull analytics programmatically will find no such option listed. Nothing is broken, and the absence isn't a permissions error, since those two roles are not shown it on that page. The next step is to ask the Primary Owner, who can turn on the Analytics API and generate the key.